**Q: To get HD in the Zoom Video SDK for Web, I only need to pass `Video_720P` to `attachVideo()`, don't I?**

That isn't enough. According to the video-rendering guide in the Zoom plugin for Claude, HD video, meaning 720P and 1080P, requires WebRTC mode, and you enable it during initialization by setting `webrtc: true` in the options for `client.init()`:

```javascript
await client.init('en-US', 'Global', {
  patchJsMedia: true,
  webrtc: true,  // Required for HD video
});

const element = await stream.attachVideo(userId, VideoQuality.Video_720P);
```

With the client initialized this way, you can request the higher qualities. The guide's example also sets `patchJsMedia: true`, but `webrtc` is the option it marks as required for HD. Before attaching at `VideoQuality.Video_1080P`, it checks device support with `stream.isSupportHDVideo()`.